Some members of a console-managed organization get no lasting connection from Claude for Microsoft 365: those whose gateway or Foundry resource accepts nothing but Microsoft Entra tokens and whose Office doesn't sign in on the add-in's behalf. Their fallback is typing a gateway token or Foundry key into the connection form, and that credential isn't renewed. Excel, PowerPoint, and Word on the web, along with Office versions lacking nested app authentication, are the environments where admins shouldn't count on Microsoft sign-in.